Follow one declined Claude API request from start to finish. Claude refuses it, and the response that comes back is called a refusal. A different model then takes the request over, which Claude Platform terms fallback. If the refusal has a credit token, which depends on defined conditions, a retry that matches what is required can use the token for redemption, and the thing redeemed is fallback credit.